**Managing conversations while the agent is stopped**

An app can browse and organize past conversations with no agent subprocess running, including conversations that were written by the Claude Code CLI. This is possible because transcripts are files under `~/.claude/projects/`, and the Claude Agent SDK's session tools do nothing but operate on those files. In Python, starting with `claude-agent-sdk` v0.1.51, those tools are `list_sessions()` for listing, `get_session_messages()` for reading, `rename_session()` and `tag_session()` for organizing, and `fork_session()` for branching. They are equally usable while the agent is running.